Tomás maintains an internal reporting app, and its repository has filled up with large JSON schema definitions, one for each kind of document that Claude reads through Amazon Bedrock. He spends more time editing those definitions than building features.

The flexible `to_json` tool approach removes the work of constantly writing and managing large schemas. Tomás defines a single generic tool, `to_json`, whose input schema accepts any object, and he states the required fields in each prompt. The separate definitions are no longer needed for tasks that move to this method.

He should weigh the trade-off first. The results are not quite as good as those of a dedicated schema, though the JSON output is still of high quality and takes much less setup. Critical production extractions should keep their dedicated schemas.